# Configuration review: a change request for a third-party Claude Desktop deployment

An administrator submitted this list of managed configuration items for a third-party (3P) deployment moving to Claude Desktop v1.18286.0 (2026-07-02). The stated goals were to offer the team's own plugins, switch off Claude Code's bundled skills, and let the Microsoft 365 connector request one more scope.

```
disableDefaultPlugins
disableBundledSkills
Microsoft 365 connector scope: MailboxSettings.Read
```

**Line 1: remove.** Version v1.18286.0 deleted the `disableDefaultPlugins` key, which had no effect on 3P deployments. The same release ended the automatic addition of Anthropic's default plugin marketplace on those deployments.

**Missing item: add `allowedPluginMarketplaces`.** Nothing in the list supplies the team's plugins. This key arrived in v1.17377.1 (2026-06-30) and was marked beta when v1.18286.0 named it as the way to provision marketplaces. Git repositories configured in it showed up under the Organization tab of the plugin Directory. Since v1.17377.1 the Directory refreshed admin-configured marketplaces automatically when the source repository updated.

**Line 2: keep.** `disableBundledSkills` was added in v1.15962.0 (2026-06-25) and turned off Claude Code's bundled skills and workflows on that device. Users there should be told that bundled workflows such as `deep-research` are included.

**Line 3: keep.** The built-in Microsoft 365 connector's `scope` field began accepting `MailboxSettings.Read` in v1.15962.0, which is earlier than the target version.

The corrected list:

```
allowedPluginMarketplaces
disableBundledSkills
Microsoft 365 connector scope: MailboxSettings.Read
```